Tracking what users do, watching for changes in configuration, and bringing Claude usage data into compliance infrastructure that a company already runs are tasks that fall to security and compliance teams. For organizations on the Claude Platform, Anthropic named all three as supported uses of one tool in its March 30, 2026 announcement. That tool, which opens an organization's audit logs to programmatic access by admins, is the Compliance API.